A regional bus company runs a self-hosted Claude Managed Agents deployment, and its agents need tokens to call a scheduling MCP server. The IT lead already runs Keycloak, the open-source identity and access management server, and wonders whether it can hand out those tokens.

It can. Keycloak works as the authorization server that accepts workload authorization grants, which are the grants that the self-hosted deployment signs. One gap needs attention: Keycloak doesn't check a grant's `typ`, `agent_id`, or `resource`.

The setup supplies a substitute for each. A dedicated realm replaces the `resource` check, a required `platform` claim replaces the `typ` check, and one Keycloak user for each agent replaces the `agent_id` check. Because the steps make up for those missing checks, the IT lead must skip none of them.